A maintenance manager wants to see which causes stopped his machines yesterday, and how much of the lost time operators logged with no useful cause.

The claude-for-manufacturing plugin's pulse day record, written once per site per production day, holds both. `downtime_by_reason` lists entries with `reason_code`, `minutes` and `events`, and `downtime_minutes_total` gives the total. Both cover ranked records only, and both are null when the downtime export is missing. `uncoded_share` captures downtime coded `Other` or left blank:

```yaml
downtime_by_reason:
  - { reason_code: MECH-01, minutes: 51, events: 1 }
  - { reason_code: MECH-03, minutes: 44, events: 1 }
downtime_minutes_total: 95
uncoded_share: { events: 0, minutes: 0, of_events: 2, of_minutes: 95 }
```

Here two events account for 95 minutes, and none was uncoded. A null total would mean the export was missing, not that the machines ran all day.